**Decision guide: choosing an XO Medtech skill for a campaign question**

The XO Medtech plugin for Claude includes five skills: campaign-health-check, daily-outreach-todo, draft-in-my-voice, plan-outreach-sequence and push-approved-to-crm. A skill here is a named task with a description of when to use it. Three of the five deal with a campaign's outreach as a whole or as a list of work, and the user's question decides which one applies.

**"Who should I contact next?"** Choose plan-outreach-sequence. It selects a segment of companies and contacts in an XO Medtech campaign and prepares drafts of their first outreach emails for review. It is also the skill for a user who wants to start outreach on a campaign.

**"What outreach is due?"** Choose daily-outreach-todo. It goes through today's outreach to-do list for a campaign, taking one contact at a time. A user who wants to work their sequence or their follow-ups belongs here as well.

**"What is the status of my campaign?"** Choose campaign-health-check. It summarizes how a campaign is doing, covering outreach progress, what is overdue, who replied and what to do next. Its scope can be a single XO Medtech campaign or all of them.

The last two choices both touch on pending work. The difference is in the result: campaign-health-check gives a summary that includes overdue items, while daily-outreach-todo works through the contacts on today's list. The difference between plan-outreach-sequence and daily-outreach-todo is the stage, since the first drafts opening emails for a chosen segment and the second handles what is due today.